Lena has just joined an engineering team where colleagues routinely mention Claude in Slack and give it jobs. She has watched a few exchanges but isn't sure where to hand it work or what to do when a result misses. Her manager has given her an afternoon for training.

Her colleagues are using Claude Tag, and Claude Academy offers a course for her situation: "Introduction to Claude Tag". It has 11 lessons and 1 quiz and takes 2.5 hours, so it fits in the time she has. The course teaches where to hand Claude Tag work, how to steer and correct it, and the habits that help a person and their team get more from it over time. If Lena wants a quick first look beforehand, "Getting started with Claude Tag" is a 3-minute tutorial.